Regulated environments are the setting that one Claude marketplace plugin for credit research says it was designed for. Its listing cites two features in that connection: authentication and entitlement controls, which it describes as enterprise-grade. The plugin making this claim is Fitch Solutions, which provides access to Fitch Ratings research and data, CreditSights intelligence, and BMI risk analysis.